The Claude Code page under **Organization settings** in claude.ai, at claude.ai/admin-settings/claude-code, is where an owner can enable Claude Code Desktop for local sessions. This step is needed in a Claude Enterprise organization with customer-managed encryption keys (CMEK), because Claude Code Desktop is off by default there. Code Review is handled differently under CMEK: it is off and doesn't run on pull requests.